Fine-grained control over Claude Code's changes comes from working in turns: ask, wait for the response, look over what changed, ask again. The cost is that the developer has to stay attentive for the whole process. This synchronous style is how a local session in the terminal or editor usually goes, whereas a cloud session lets the developer leave and review finished work later.